Three different commands make up the setup routine for a community theater's script-analysis helper: one lists models, one uploads a PDF, and one starts an agent session. The volunteer developer assumes each will need its own trick for seeing the network traffic and starts hunting for per-command options.

One flag covers all three. In the `ant` CLI for Claude Platform, `--debug` is a global flag that works with any command, whatever the resource or endpoint. It prints the full HTTP request and response, headers and body, to stderr, with API keys redacted.

```bash
ant --debug models list
ant --debug files upload --file ./report.pdf
ant --debug beta:sessions:events list --session-id session_01...
```

The last line shows that the flag also applies to nested resources, written with colons, and to beta resources such as sessions, which live under the `beta:` prefix.